**Making a Zoom Team Chat button respond to clicks**

For a button in a Zoom chatbot message to work, its item must carry a `value` next to its `text` label, as in `{ "text": "Click Me", "value": "clicked" }`. The following actions block omits that field and is therefore wrong:

```javascript
{
  "type": "actions",
  "items": [
    { "text": "Click Me" }  // Missing value!
  ]
}
```

The Zoom plugin's Team Chat troubleshooting guide, kept in the anthropics/knowledge-work-plugins GitHub repository, names the absent `value` as the cause of the issue it calls "Buttons not clickable".